When a pharmacy-shelf planner's user clicks "No", the Go backend simply skips to the next event and sends nothing. The developer reasoned that silence means refusal, yet the agent never moves on.

Claude Managed Agents streaming code in Go states a refusal as explicitly as an approval. Every event whose `EvaluatedPermission` is `ask` marks a tool call paused for the client's decision, and each one gets an `OfUserToolConfirmation` event via `client.Beta.Sessions.Events.Send`. The send therefore sits outside the yes/no branch, and only `Result` changes.

```go
result := anthropic.BetaManagedAgentsUserToolConfirmationEventParamsResultDeny
if approve(current) { // developer-written; false on "No" or when unattended
    result = anthropic.BetaManagedAgentsUserToolConfirmationEventParamsResultAllow
}
// sent for both outcomes
if _, err := client.Beta.Sessions.Events.Send(ctx, session.ID, anthropic.BetaSessionEventSendParams{
    Events: []anthropic.BetaManagedAgentsEventParamsUnion{{
        OfUserToolConfirmation: &anthropic.BetaManagedAgentsUserToolConfirmationEventParams{
            ToolUseID: current.ID,
            Result:    result,
        },
    }},
}); err != nil {
    panic(err)
}
```

Here `current` is the event from `stream.Current()`, and its `ID` identifies the call being refused.